**Per-model values and top-level values in one Claude Code settings file**

Some Claude Code options exist twice: once as a top-level key and once inside `modelSettings`, where they apply to a single model. The `modelSettings` key is unset by default and is accepted in all four settings files: user (`~/.claude/settings.json`), project (`.claude/settings.json`), local (`.claude/settings.local.json`), and managed. It maps a model name to an object that may hold any of three fields.

| Field | Value |
| :- | :- |
| `effortLevel` | `"low"`, `"medium"`, `"high"`, or `"xhigh"` |
| `maxEffortLevel` | The highest effort level the model may run at |
| `autoCompactWindow` | A token count of `100000` or more, or `"auto"` for the window tuned for the model |

The per-model `autoCompactWindow` requires Claude Code v2.1.288 or later, and the `/autocompact` command saves its value there.

Within a single file, the per-model value beats its top-level counterpart. A model's `effortLevel` in `modelSettings` outranks the top-level `effortLevel`, and a model's `autoCompactWindow` outranks the top-level `autoCompactWindow` for that model.

```json
{
  "effortLevel": "medium",
  "modelSettings": {
    "claude-opus-5-5": {
      "effortLevel": "xhigh",
      "autoCompactWindow": "auto"
    }
  }
}
```

With this file, Opus 5.5 takes `xhigh` from its own entry and not the top-level `medium`. It also uses the auto-compact window tuned for Opus 5.5, and it would keep doing so if a top-level `autoCompactWindow` were added to the same file. A per-model window of `50000` would fall below the allowed minimum of `100000`.